**Q: I'm passing someone's claude.ai user ID to `claude_tag_user_ids[]` in the cost report. That's the right ID, isn't it?**

It's the wrong kind. On `GET /v1/organizations/analytics/cost_report` (legacy, Claude Enterprise plan, `read:analytics` scope), `claude_tag_user_ids[]` filters Claude Tag (Claude in Slack) usage by Slack user ID, for example `U0123ABCDEF`, not by claude.ai user ID.

```http
GET /v1/organizations/analytics/cost_report?starting_at=2026-03-01T00:00:00Z&claude_tag_user_ids[]=U0123ABCDEF
```

Two kinds of usage never match this filter: usage that isn't Claude Tag, and Claude Tag usage that isn't attributed to a single user. For per-person values, add `group_by[]=claude_tag_user_id`. That grouping can't be combined with `group_by[]=rbac_group_id` or the `rbac_group_ids[]` filter.